Client View and Component View are two views of the Zoom Meeting SDK for web, as distinguished in the Zoom plugin for Claude's reference "Web: Joining Meeting Timeout / Browser Restriction". The reference pairs Client View with the CDN and the identifier `ZoomMtg`. It pairs Component View with npm and the identifier `ZoomMtgEmbedded`. Which of the two an app uses is one of the quick questions the reference says to ask about a join timeout or browser restriction error.